Chinedu teaches a university course in which students build C# apps on Claude. His starter project, assembled in mid-April 2026, pins version 0.4.0 of the library for Amazon Bedrock. One student cannot find an Opus model that she read about, and another asks whether the library offers anything for budgeting tokens.

Both students need the next release. Version 0.5.0 of the Anthropic C# SDK's Anthropic.Bedrock package, released on 2026-04-16, added three API items: the model `claude-opus-4-7`, token budgets and `user_profiles`. Version 0.4.0 shipped on 2026-04-14, only two days earlier, which explains why the starter project just missed them. Chinedu can update the template to Anthropic.Bedrock 0.5.0 or newer so that the whole class has the SDK's support for `claude-opus-4-7`, token budgets and `user_profiles`.